Tomás runs the backend for a fitness studio's booking site. Members approve Zoom access and come back with a code in the URL, and he needs to turn that code into something he can call the API with. The Zoom plugin's Express.js OAuth example, in Anthropic's knowledge-work-plugins repository, POSTs the code to Zoom's token endpoint, `https://zoom.us/oauth/token`. The app identifies itself with a Basic header holding its client ID and secret, joined by a colon and base64-encoded:

```javascript
const credentials = Buffer.from(
  `${ZOOM_CLIENT_ID}:${ZOOM_CLIENT_SECRET}`
).toString('base64');

const tokenResponse = await axios.post(
  'https://zoom.us/oauth/token',
  `grant_type=authorization_code&code=${code}&redirect_uri=${REDIRECT_URI}`,
  {
    headers: {
      'Authorization': `Basic ${credentials}`,
      'Content-Type': 'application/x-www-form-urlencoded'
    }
  }
);
```

The call sits inside a `try` block. If it throws, the `catch` logs `error.response?.data` with `console.error('OAuth error:', ...)` and answers the browser with HTTP 500 and "Authentication failed".